Marta administers her company's Claude setup, and a colleague has asked her to get rid of an outdated price list file for good, so that nobody quotes from it again. She wants a programmatic way to remove that one file and nothing else.

The Delete file endpoint of the Claude API's Compliance API does this job. The call is:

```
DELETE /v1/compliance/apps/chats/files/{claude_file_id}
```

It targets one specific file, named by its ID in the path, and deletes it permanently. Marta should confirm that she has the right ID before sending the request, because the operation is destructive and cannot be undone. If she deletes the wrong file by mistake, the deletion stands.